**I'm self-hosting the thing that'll receive Claude's traces. What protocol, encoding and port does it have to speak?**

The Claude API delivers OpenTelemetry spans to an OTLP/HTTP endpoint that accepts protobuf encoding, at an HTTPS URL on port 443. All of those properties are requirements for a destination. Watch the port if you run an OpenTelemetry Collector: its OTLP/HTTP receiver listens on 4318 by default, which doesn't meet the requirement. You have two ways to fix that. Configure the receiver to accept HTTPS on port 443, or put a load balancer or reverse proxy in front of the Collector.